**From prompt to output files: a sequence in Clinical Trial Forecast**

A run of the Clinical Trial Forecast skill (anthropics/life-sciences repository) passes through five phases: Registry, Trial cards, Research, Model and Report. The sequence below follows the files that appear as helpers, the skill's sub-agents, start a step and then work through the second and third phases.

1. **Before a step begins.** The script `scripts/ft_tools.py` produces the step's complete prompt as a file. Every `{{placeholder}}` in the `prompts/` text has already been replaced using `project.json` and the files on disk, so the helper substitutes nothing by hand. The helper finds the file's name in its brief, reads the file and follows it.

2. **Trial cards: the workers answer.** In this phase a fact card is written for each key trial from a 24-item checklist. Each checklist worker group puts its answer into `analyses/<NCT>/groups.json`, where `<NCT>` stands for a trial's NCT id. The card step's brief covers this.

3. **Trial cards: the tools write.** After the answers are in `groups.json`, the tools write `analyses/<NCT>/items/*.json` and `groups/*.md`.

4. **Research.** This phase answers questions from the person's files and re-derives the key numbers. Each research answer is stored under these names:

```
research/iterNN/qNN.json
qNN.check.json
qNN.md
```

The file `research/iterNN/qNN.json` and the Markdown file `qNN.md` hold the answer, and `qNN.check.json`, which sits beside the JSON answer, holds the number check.